**What a text search can catch in an Agent Skill, and what needs a reader**

Reviewing an Agent Skill goes faster when the mechanical checks are separated from the ones that take judgment. The Skill's main file is `SKILL.md`, whose YAML frontmatter requires a `name` and a `description`.

**Found by counting or pattern matching**

- A `name` longer than 64 characters is invalid.
- A `name` with any character beyond lowercase letters, numbers and hyphens is invalid. `sales-report-2` passes, while `Sales_Report` fails on its uppercase letters and its underscore.
- XML tags break the rules in either field.
- A `description` that is empty or longer than 1,024 characters is invalid.
- A backslash in a path marks it as Windows-style. All paths in a Skill use forward slashes, as in `reference/guide.md`.
- A known MCP (Model Context Protocol) tool name with nothing in front of it needs its server name and a colon. The format is `ServerName:tool_name`, so `create_issue` becomes `GitHub:create_issue`, which avoids "tool not found" errors.

The `name` must also avoid reserved words, so a name with valid characters and a valid length can still be rejected.

**Found only by reading**

A search can confirm that the description has text in it, but a person has to decide whether that text is good. The reviewer asks whether it is specific, whether it includes key terms, and whether it covers both what the Skill does and when to use it. A description that answers only one of those last two questions is incomplete, even at a legal length.

Numbers in scripts are similar. Locating every literal value is easy, while deciding whether each one is justified is not. An unexplained value is a "voodoo constant", and a Skill's code should contain none.